Shorter tasks that fall outside any regular process or schedule have their own pattern in the Claude Code team's taxonomy of loops. The user sends a prompt to start the work, and Claude ends it on its own judgment, either because it considers the task finished or because it needs more context. Fewer turns keep usage down, and the team's two methods for that are specific prompts and better verification through skills. The pattern's name is the turn-based loop.